**`policyHelper` in Claude Code managed settings**

A `policyHelper` is an executable named in an organization's MDM policy or managed settings file. Claude Code runs it at startup to compute managed settings, the organization-wide settings that apply above every other level. The helper's output matters when two conditions hold: the managed source Claude Code selected configures the helper, and the helper emits a `managedSettings` object. That object then serves as the only managed settings for the session. It replaces even the keys Claude Code would otherwise read from every admin source, apart from a few keys that are exceptions.